**For a threat model: what can our forward proxy see or do if it decrypts all of a Claude Enterprise MCP tunnel's connections?**

Record two capabilities. A forward proxy that inspects all of the tunnel stack's connections can read both of the tunnel's tokens, the connect token and the setup token. It can also send requests of its own to your MCP servers, so it is more than a passive observer. The other option for a TLS-intercepting proxy is to exempt the tunnel client's hostnames, `elm.relay.anthropic.com` and `maple.relay.anthropic.com`, from interception for the stack's egress addresses only. Under either option, keep the `Authorization` header out of the proxy's logs.